**Q: I keep seeing `create_skills_message` in the Claude Skills finance example. What goes in and what comes back?**

It is the helper function that the Claude Cookbook notebook "Claude Skills for financial applications" (October 15, 2025) uses to generate each document with the Anthropic Python SDK (2.0.0 or later). You pass the `Anthropic` client, a prompt, a list of Skill objects and a `prefix` string. Two values come back: the API response and a list of file download results. The Excel step of the reporting pipeline calls it this way:

```python
excel_response, excel_results = create_skills_message(
    client,
    excel_pipeline_prompt,
    [{"type": "anthropic", "skill_id": "xlsx", "version": "latest"}],
    prefix="pipeline_1_metrics_",
    show_token_usage=False,
)
```

Here `excel_pipeline_prompt` is the string describing the workbook.